# Choosing a Resource Type for a Managed Agents Deployment

When you call `POST /v1/deployments` in the beta Managed Agents part of the Claude API, you create a deployment, which is an agent set up to run autonomously. Its optional `resources` array decides what is mounted into each session's container. The right entry depends on where the material lives.

**The material is in a GitHub repository.** Use `type: "github_repository"` and give the `url`. A private repository requires `authorization_token` so that it can be cloned, while the token is optional for a public one. Unless `mount_path` says otherwise, the repository appears at `/workspace/<repo-name>`.

**The material is a file you uploaded via the Files API.** Use `type: "file"` with that upload's `file_id`. The file has to be uploaded before you refer to it. Its default mount path is `/mnt/session/uploads/<file_id>`, and `mount_path` overrides that.

**The material is in a memory store.** Use `type: "memory_store"` with a `memory_store_id` that starts with `memstore_`. The store must belong to the organization and workspace of the caller. Two further choices follow:

- `access` is `read_write` when you omit it. Pick `read_only` if sessions should only consult the store, because that mode mounts it as a read-only filesystem.
- `instructions` is optional guidance, specific to this attachment, that tells the agent how to use the store. It can be up to 4096 characters long and is rendered into the memory section of the system prompt.

```json
{
  "type": "memory_store",
  "memory_store_id": "memstore_glossary01",
  "access": "read_only",
  "instructions": "Look up product terms here before writing a summary."
}
```

The three types can be listed together in the array, which holds a maximum of 500 entries.